**Clearing the `Sign in again to continue` card**

The `Sign in again to continue` card in the Claude Desktop app's Code tab carries a **Sign in again** button. Click it, then sign in. The Code tab may also show a banner at the top that starts with `Sign in again to use Claude Code`. In that case, click **Sign in again** on the banner.